**How do I make Claude Haiku 5.5 think less?**

*On Claude Haiku 4.5 we ran one job with no thinking and another with a tiny budget, purely to save tokens. What's the equivalent knob now?*

Use effort. On Claude Haiku 5.5, the request field `output_config.effort` sets how much the model thinks, for example `"output_config": {"effort": "medium"}`. Pair it with `thinking: {"type": "adaptive"}`, or omit `thinking`, since adaptive thinking is on in either case.

For both of your jobs, pick a lower effort level. Claude Haiku 5.5 does less thinking at a lower level, and on simpler requests it can skip thinking altogether. A small `budget_tokens` value is no longer an option, because Claude Haiku 5.5 rejects `{"type": "enabled", "budget_tokens": N}` with a 400 error.